# Who said what: claims about Claude Mythos and government cyber defense

Anthropic's November 30, 2026 announcement of Claude Mythos 5.2 in AWS GovCloud (US) included statements from several parties. Each claim below is listed under the party that made it.

**Anthropic, on the mission.** Agencies must keep the services they provide from being disrupted by cyber attacks, and this includes critical services behind benefit payments, emergency response and public health. Claude, the company says, helps teams know where they are vulnerable and what to fix first.

**Program participants, on results.** At least 129,000 verified software vulnerabilities were uncovered between April and July 2026, according to reports from a subset of the organizations in Anthropic's earlier limited-access program for Claude Mythos models.

**AWS, on controls and infrastructure.** Alex Martinez is Director of Global Government Solutions Architecture at AWS. Martinez said that government security teams want frontier AI for cyber defense "without giving up the controls their missions require," and that Claude Mythos 5.2 in AWS GovCloud (US) lets verified defenders find and fix vulnerabilities faster, "on infrastructure built for ITAR workloads and operated by U.S. citizens."

**Booz Allen, on national advantage.** Brad Medairy, the company's president of national cybersecurity, called it critical that the government can use cyber models "to proactively harden against rapidly evolving threats." Citing Booz Allen's own research, he said that vulnerability discovery "remains a clear U.S. advantage over other global models."